A game studio's community manager distrusts a player table that has few blanks yet still produces strange totals. Beyond null rates, the `/explore-data` skill in the data plugin of anthropics/knowledge-work-plugins flags several other problems. Low-cardinality surprises are columns with fewer distinct values than expected, such as a "user_id" with only 50 distinct values. High-cardinality surprises are columns that should be categorical but have too many distinct values. The skill checks whether a natural key exists and has duplicates, and flags extremely skewed numeric distributions that could affect averages. Encoding issues include mixed case in categorical fields, trailing whitespace and inconsistent formats. Suspicious values include negative amounts where only positive ones are expected, future dates in historical data, and placeholders like "N/A", "TBD", "test" or "999999".